On Google Cloud, the right client in the beta Anthropic Rust SDK depends on who manages the Claude models. When Anthropic manages them, enable the `google-cloud` Cargo feature and import `anthropic::platforms::google_cloud`. When Google manages them, both the feature and the module under `anthropic::platforms` are named `vertex`. Applications on Microsoft Foundry also use one name for the feature and the module, and that name is `foundry`.

```bash
# Claude Models on Google Cloud (Anthropic managed)
cargo add anthropic --features google-cloud
# Claude Models on Google Cloud (Google managed)
cargo add anthropic --features vertex
# Microsoft Foundry
cargo add anthropic --features foundry
```